**Comparing three tool schemas in `anthropic_beta_bedrock_agent`**

`anthropic_beta_bedrock_agent` is the data source in the Anthropic Terraform provider, currently a public beta, for a Managed Agents agent on Amazon Bedrock. The nested schemas under its `tools` list differ in what they name and where they record whether something is enabled. All of the attributes below are read-only.

| Nested schema | Attributes |
|---|---|
| `tools.custom` | `name` (String), `description` (String), `input_schema` (String), `permission_policy` |
| `tools.mcp_toolset` | `mcp_server_name` (String), `configs` (Attributes List), `default_config` (Attributes) |
| `tools.mcp_toolset.configs` | `name` (String), `enabled` (Boolean), `permission_policy` |
| `tools.agent_toolset_20260401.default_config` | `enabled` (Boolean), `permission_policy` |

A custom tool is described directly by its four attributes. It carries a description and an input schema, and `enabled` is not among its attributes.

An MCP toolset is identified by `mcp_server_name` rather than by `name`, and it has no `permission_policy` at its top level. Its settings sit one level down, in the `configs` list and in `default_config`. Each entry in `configs` has a `name`, an `enabled` flag and a `permission_policy`, which is the permission policy for tool execution.

The smallest of these schemas is the default configuration of `agent_toolset_20260401`. With only two attributes, `enabled` and `permission_policy` (again the permission policy for tool execution), it matches an MCP `configs` entry except that it has no `name`.